Managed Agents does not support service tiers, and that exclusion covers Priority Tier. Service tiers are the Claude API's levels of service (Priority Tier, Standard, and Batch), now a legacy feature. On the Claude API, the feature is available through the Messages API on select models, where the `service_tier` parameter controls which tiers a request can use. Priority Tier on the Messages API also needs a Priority Tier commitment, and Anthropic no longer sells commitments, so only existing holders can use it.